**What does a plugin's scan result actually control?**

*New to Claude Enterprise plugins. Is `content_scan` purely informational, or does it block something?*

While your organization has content scanning on, a version's `content_scan` decides two things. The first is whether members can get the plugin while that version is served. The second is how the Plugins API answers a request to make that version the served one.

Two states clear both checks: `status` `completed` with `assessment` `pass` or `warn`, and `content_scan: null`, which marks a version that was never scanned (one stored before scanning was turned on, for instance). Clearing the scan does not grant access, though. For an organization-owned plugin, the installation settings must also make it available to the member.